**Restricting models, providers, or marketplaces when hosts can supply settings**

A fleet that limits which models, API providers, or plugin marketplaces developers use in Claude Code can't rely on the `allowManaged*Only` locks for it. Even with all five on, a list passed by the launching app as a parent setting is honored if the winning managed source has no value for the key. The restriction therefore has to live in that winning source. Use `availableModels` for models, `allowedProviders` for providers (Claude Code v2.1.285 or later), and `strictKnownMarketplaces` for marketplaces (Claude Code v2.1.282 or later).